Teachers using a lesson-planning agent on Claude Haiku 5.5 often add a request while the agent is still searching the school's worksheet library. The developer wants Claude to pick up that request without starting over.

With the Claude Messages API on Claude Sonnet 5.5 or Claude Haiku 5.5, a system message is the wrong carrier for the teacher's words. These models are trained to resist prompt injection through tool results and might ignore a `role: "system"` message that follows one. Instead, the app appends the words as a `text` block after the last `tool_result` block in the same `user` message:

```json
{
  "role": "user",
  "content": [
    { "type": "tool_result", "tool_use_id": "toolu_01", "content": "7 worksheets found" },
    { "type": "text", "text": "Also add a five-minute warm-up activity." }
  ]
}
```

If the round produced several tool results, the `text` block goes after the final one.